**A friend on Claude Platform told me to click Verify and wait for "Connected". I'm on Claude Enterprise. Same thing?**

The two products report differently when checking a customer-managed encryption key (CMEK) from Azure Key Vault. Your friend's flow is the Claude Platform one. In the Claude Console, clicking **Verify** next to the key shows **Connected** on success or **Connection failed** otherwise.

On Claude Enterprise, the check follows your click on **Add** and can take up to 30 seconds. Success shows **Encryption key configured.**, and you click **Done**. Failure shows **The encryption key couldn't be added.**, in which case you find the cause and retry. A key added on Claude Enterprise is permanent for the whole organization.